**How Claude sees the result of a click**

After clicking or typing in a web application under test, an agent has to learn what the interface now looks like before it picks another step. Claude gets that view because a fresh screenshot comes back from each tool call, whether the action was `left_click`, `type` or `screenshot` itself. The feature that provides this visual feedback loop is Computer Use.